The operations manager of a moving company wants to mark a ticket "done: 35% saved" for the quoting assistant that runs on the Claude API. The 35% came from an engineer who studied token usage and worked out what a shorter prompt and prompt caching might be worth. Nothing has shipped yet.

That number belongs in the plan. On the Claude API, the saving calculated for a cost lever (one change that lowers spend) before the change is made is a ceiling used to decide what deserves testing. The result is whatever validation later measures: apply one change, run the project's eval on its own workload, then keep or revert it. Anthropic's published figures are directional too, with no guarantee attached. Validation runs spend real API money, so each needs approval with its expected cost, or one approved measurement budget that covers them all.